A test engineer hard-coded one identifier for all his background jobs. One Model Context Protocol (MCP) server rejects his second, different job, while another server raises no complaint. Under SEP-1686 (Tasks, created 2025-10-20), the `taskId` is a client-generated unique identifier, and the duplicate error depends on whether the receiver (the side running the task) validates uniqueness. If it does, a request whose `taskId` was already used for a different task gets JSON-RPC error `-32602` (Invalid params):

```json
{
  "jsonrpc": "2.0",
  "id": 73,
  "error": {
    "code": -32602,
    "message": "Task ID already exists: 786512e2-9e0d-44bd-8f29-789f320fe840"
  }
}
```

His fix is to generate a fresh ID for each task and not count on the server to catch reuse. SEP-1686 is a historical record of the experimental tasks feature shipped in the `2025-11-25` specification.